**Why prompt and tool fixes should start with fresh conversations**

New instructions, such as a request for more detail, or a revised tool definition should be rolled out only in conversations that begin after the change. With Claude Opus 5.6, the Messages API checks that the system prompt, tools, and messages preceding a returned thinking block are intact. Subtler differences count as well: a history missing an empty thinking block, or an MCP server whose tool list has changed, can fail the check. The default result is a 400 error, "bound to a different conversation".